**Decision guide: setting a command policy for Claude's bash tool**

Before an application executes commands that Claude requests through the bash tool (`bash_20250124`), its developers have four questions to settle.

**Where will the shell run?** Inside a container or a virtual machine, with the whole session in it. Isolation is the control that provides security. Validation code in the application catches obvious mistakes like a tripwire and enforces no boundary.

**Does the example validator fit the workload?** Anthropic's Python example, `validate_command(command)`, accepts nine programs (`ls`, `cat`, `echo`, `pwd`, `grep`, `find`, `wc`, `head`, `tail`) and turns away spaced `&&` chains, pipes and redirection. Anthropic's other bash tool examples depend on those constructs. A job that redirects output into a file needs a different policy, and each application chooses its own permitted commands and operators.

**How will verdicts be read?** The function returns a tuple:

| Return value | Cause |
| --- | --- |
| `(True, None)` | No check objected |
| `False`, "Could not parse command" | `shlex.split` raised `ValueError` |
| `False`, "Empty command" | No tokens |
| `False`, "Command '...' is not in the allowlist" | Unlisted first token |
| `False`, "Shell operator '...' is not allowed" | Refused later token |

The first row is no guarantee of safety, since the checks target only obvious errors.

**What will commands find in their environment?** They should not find Anthropic credentials. The Python example removes three variables when it launches bash:

```python
keys = ["ANTHROPIC_API_KEY", "ANTHROPIC_AUTH_TOKEN", "ANTHROPIC_IDENTITY_TOKEN"]
unset = [arg for key in keys for arg in ("-u", key)]
argv = ["/usr/bin/env", *unset, "/bin/bash"]
```

That list is the first argument to `subprocess.Popen`. Each `-u` flag unsets one variable, so commands run in the session don't inherit the key or either token.